**Reporting eval cost to my manager**

*I've been asked what our last Claude eval run cost. A bunch of cases were retried, and a few never produced a grade. Those gave us nothing, so can I leave them out?*

Include them. Spend accounting covers every attempt, retried and failed ones alike, because a call that was billed and then failed still cost money. Consider a model call that returns normally just before your grader crashes: there is no score, yet the call completed and has usage.

The runner has to preserve the data for this. Whenever the call completed, the error row for that attempt should carry its `model` and `usage`. Your total then combines usage from `results.jsonl` with usage from the error rows in the `errors.jsonl` sidecar.